**MCP server on self-hosted Managed Agents: any server-side setup?**

*Self-hosted Claude Managed Agents. Connecting an MCP server, token in a vault, maybe OAuth. Extra config needed?*

Yes. A self-hosted Claude Managed Agents server keeps an allowlist for MCP servers, and the host of the MCP server you want to connect has to be on it. Add that host before you follow the hosted MCP connector and vault authentication examples.

OAuth credentials require a second entry: add the host of the OAuth token endpoint as well. An OAuth setup therefore means checking two hosts against the allowlist, the one that serves MCP and the one that serves the token endpoint.